Google Tag Manager by Markifact, a plugin for auditing, building and publishing Google Tag Manager in Claude, holds the Verified developer tier in the Claude plugin marketplace on claude.com. The marketplace defines the tier this way: "Verified plugins come from developers whose identity Anthropic has verified." The developer named on the listing for this plugin is Markifact.